**curl call for Stream Events on the Claude API**

The Stream Events endpoint of Managed Agents (beta) returns a session's events as server-sent events. Its curl call on the Claude API consists of the URL and three headers: an API version, the Managed Agents beta flag and a bearer token. It reads two shell variables, `SESSION_ID` for the session and `ANTHROPIC_API_KEY` for the key.

```bash
curl https://api.anthropic.com/v1/sessions/$SESSION_ID/events/stream \
    -H 'anthropic-version: 2026-10-21' \
    -H 'anthropic-beta: managed-agents-2026-04-01' \
    -H "Authorization: Bearer $ANTHROPIC_API_KEY"
```